Henrik, a platform administrator, restricts which folders Claude may touch, but he also wants overnight jobs on the team's Linux servers to keep editing files after engineers close their laptops. He assumes he has to give up one of the two.

He can have both. With `allowedWorkspaceFolders` set, Claude Desktop checks each file read, search and edit in an SSH remote session before it happens. On a Linux or macOS host, the Claude Code engine can check the path itself when it gets no answer within about 10 seconds. It checks against the list that was in force when the engine started.

This requires an engine started by Claude Desktop 6.6395.0 or later. Henrik should get engineers onto that version or a newer one, bearing in mind that an engine started by an older version can't do the check.